A required `--output` flag is an option for Agent Skill scripts whose output is large and not amenable to pagination. The agent must pass the flag with one of two values: an output file, or `-` to explicitly opt in to stdout (standard output). It is the alternative to defaulting to a summary or limit with flags like `--offset`, and it addresses the same problem, which is that many agent harnesses truncate long tool output automatically.